**Where each setting goes when hand-writing thinking JSON for Claude Opus 5.6**

When writing Messages API JSON by hand, it is tempting to group every reasoning-related setting in one object, but the API splits them. The value `"summarized"` belongs to `display`, which sits next to `type` in `thinking`. The value `"high"` belongs to `effort`, whose place is the top-level `output_config` object.

```bash
curl https://api.anthropic.com/v1/messages \
  -H "Content-Type: application/json" \
  -H "x-api-key: $ANTHROPIC_API_KEY" \
  -H "anthropic-version: 2026-10-21" \
  -d '{"model": "claude-opus-5-6", "max_tokens": 16000, "thinking": {"type": "adaptive", "display": "summarized"}, "output_config": {"effort": "high"}, "messages": [{"role": "user", "content": "What is 27 * 453?"}]}'
```